The interval between a support ticket's submission and its assignment matters because shorter waits generally mean quicker resolutions and more satisfied customers. An average below 5 minutes is what best-in-class systems often achieve, and routing with a large language model such as Claude makes near-instantaneous assignment possible. When setting success criteria for ticket routing with Claude, teams track this interval as time-to-assignment.